# How to connect the MCP Filesystem Server to Claude Desktop on macOS

The Filesystem Server is a local Model Context Protocol (MCP) server that gives Claude Desktop tools for working with files. These steps make Claude Desktop start it on every launch.

**1. Confirm Node.js.** The server needs Node.js 24 or later. Check in a terminal:

```bash
node --version
```

If Node.js is missing, install it from nodejs.org, where the LTS (Long Term Support) version is the recommended choice for stability.

**2. Open the configuration file.** Click the Claude menu in the top menu bar of macOS and choose "Settings...". The settings inside the Claude window are a different place. Select the "Developer" tab in the left sidebar and click "Edit Config". Claude Desktop opens your existing configuration file or creates one if there is none.

**3. Describe the server.** Replace the file's contents with this JSON, and put your actual computer username wherever `username` appears:

```json
{
  "mcpServers": {
    "filesystem": {
      "command": "npx",
      "args": [
        "-y",
        "@modelcontextprotocol/server-filesystem@2.4.1",
        "/Users/username/Desktop",
        "/Users/username/Downloads"
      ]
    }
  }
}
```

List only directories that you are comfortable letting Claude read and modify, since the server runs with your account's permissions.

**4. Restart.** Save the file, quit Claude Desktop completely, and open it again. The restart is what loads the new configuration and starts the server.

**5. Check the result.** In the bottom-left corner of the conversation input box, click the "Add files, connectors, and more /" indicator. Move the mouse over "Connectors", click "Manage connectors", and pick "filesystem" from the list to see the tools the server offers.